**Q: I changed some settings on a bucket that's already active as External Storage in the Claude API. I plan to call activate again to rerun verification. Will that recheck it?**

It won't. The beta Activate External Storage endpoint verifies only pending External Storage, meaning a bucket that was registered and saved as `pending_configuration`, and makes it available:

```
POST /v1/organizations/external_storage/{external_storage_id}/activate
```

Storage that is already available, active or draining comes back unchanged, without any check. Getting your active storage back from a second activate call says nothing about the bucket's new settings, because no verification ran on it.